**Is a scheduled poller for Safety Cases overkill?** *My manager thinks Anthropic will nudge us before anything is overdue, so we could skip building it.*

Build the poller. Your team has 7 calendar days to notice a Safety Case from Anthropic, investigate it, and respond, and checking Claude Platform's Safety Cases API regularly is how you find new ones in time to respond promptly. The API is in beta and belongs to the Compliance API.

The nudge your manager has in mind is a Safety Notice, a message from Anthropic about your Safety Cases or your organization. You can't count on one: an open Safety Case that has no file in your Case bucket gets no automatic reminder.